**When a design connection stops working**

Lucas, a front-end designer, has used his team's design system from Claude Code while building pages. One day the connection fails with a message containing `has closed, so this server no longer works`. A colleague sees a different notice, `This design system moved to Claude`, and another gets `This design system is moving to Claude`.

All three Claude Code messages relate to one change: the migration from standalone Claude Design to Claude. The first says that the server no longer works, and the other two say that the design system has moved or is in the process of moving. The place to go in every case is the support article "Migrate from standalone Claude Design to Claude":

```
https://support.claude.com/en/articles/17440474-migrate-from-standalone-claude-design-to-claude
```

Lucas opens that article and shares the link with both colleagues.